A yacht-charter itinerary service crashes with a stack trace whenever a scanner bot posts junk to the URL meant for Claude Managed Agents notifications. The Flask route needs a clean refusal for bad requests and a tidy way to branch on good ones.

A Python route for Managed Agents webhooks wraps `client.beta.webhooks.unwrap()` in `try`/`except` and answers 400 when verification raises. Verified events are dispatched on `data.type`, and the route ends with an empty 204:

```python
@app.route("/webhook", methods=["POST"])
def webhook():
    try:
        event = client.beta.webhooks.unwrap(
            request.get_data(as_text=True),
            headers=dict(request.headers),
        )
    except Exception:
        return "invalid signature", 400

    if event.id in seen_event_ids:
        return "", 204
    seen_event_ids.add(event.id)

    data = event.data
    match data.type:
        case "session.status_idled":
            notify_user(client.beta.sessions.retrieve(data.session_id))

    return "", 204
```

`notify_user` and `seen_event_ids` are application code. The ID check drops retries, which share one `event.id`.